**How `sshClientPath` affects `ssh-keygen` and `ssh-add`**

`sshClientPath` (Claude Desktop 1.46388.1 or later) pins the `ssh` program for SSH remote sessions, and it also guides where Claude Desktop finds two other OpenSSH tools. The app takes `ssh-keygen` and `ssh-add` from the pinned program's directory when they exist there. Otherwise, `ssh-keygen` comes from the user's `PATH`, and `ssh-add` comes from the operating system's own OpenSSH or else the `PATH`.